Starting from the AWS Console, a Claude Platform on AWS customer reaches its Access Transparency events (logs of human access to covered content by Anthropic staff) in three steps. Sign in to the Claude Console with the Admin role. Open the Compliance page at platform.claude.com/data-controls/compliance and switch on the **Compliance API** toggle. Then read the Activity Feed. The IAM policy has to permit each action: flipping the toggle takes `UpdateComplianceSettings`, and reading the feed takes `ListComplianceActivities`. Both are part of the `AnthropicFullAccess` policy.